A developer on a PHP hotel review aggregator has Claude assign each review a score from 1 to 5. Inspecting the outgoing request, he finds that his bounds are missing from the field's schema keywords and show up in its description text, and he suspects a bug.

The Anthropic PHP SDK does this on purpose. In Claude's structured outputs, where the response follows a JSON schema, five arguments of the `#[Constrained]` attribute are SDK-validated and not API-enforced: `minimum`, `maximum`, `multipleOf`, `minLength` and `maxLength`.

```php
#[Constrained(description: 'Star rating', minimum: 1, maximum: 5)]
public int $score;
```

For each of these five, the SDK takes three steps. It removes the constraint from the schema it sends, appends it to the field's description, and validates the response against it. So `$score` goes out as a plain integer with its limits noted in the description, and the range check happens in his application once the response arrives.